**Q: Some of my tool's arguments are must-haves and others are nice-to-haves. Where do I mark the difference for Claude?**

Use the `required` list in the tool's `input_schema`, the JSON Schema object that describes the arguments Claude should pass when it calls the tool. Fields named in `required` are mandatory, and fields that appear only under `properties` are optional. The `create_calendar_event` tool in Anthropic's Claude API tutorial defines five properties and requires three of them: `title`, `start` and `end`. That leaves `attendees` and `recurrence` optional.

```python
"input_schema": {
    "type": "object",
    "properties": {
        "title": {"type": "string"},
        "start": {"type": "string", "format": "date-time"},
        "end": {"type": "string", "format": "date-time"},
        "attendees": {
            "type": "array",
            "items": {"type": "string", "format": "email"},
        },
        "recurrence": {
            "type": "object",
            "properties": {
                "frequency": {"enum": ["daily", "weekly", "monthly"]},
                "count": {"type": "integer", "minimum": 1},
            },
        },
    },
    "required": ["title", "start", "end"],
}
```